Out of habit, an engineer at a jigsaw-puzzle maker wants to restrict the company's encryption key by account number. She intends to swap the long ARN condition in the key policy for a shorter `aws:SourceAccount` check.

Both halves of that swap are wrong for customer-managed encryption keys (CMEK) on Claude Platform on AWS. `aws:SourceAccount` must not be added, because the calls that Anthropic makes to the key send only the source ARN. And `aws:SourceArn` has to stay on both statements that name the service principal `aws-external-anthropic.amazonaws.com`:

```json
"ArnLike": {
  "aws:SourceArn": "arn:aws:aws-external-anthropic:*:<AWS_ACCOUNT_ID>:workspace/*"
}
```

That principal is shared by every organization on Claude Platform on AWS. The condition is what confines it to workspaces in her organization's AWS account, whose ID replaces `<AWS_ACCOUNT_ID>`. She leaves it on the statement for cryptographic actions and on the `kms:DescribeKey` statement.